`bundle_repositories` is the `type` value of the object that the Claude Tag API returns when you retrieve or update a Claude Tag Bundle's GitHub repositories. Alongside it, `bundle_id` names the Bundle, `repositories` holds the write access list, and `read_only_repositories` holds the read-only list. The API is in beta and limited to Claude Enterprise organizations.

```json
{
  "type": "bundle_repositories",
  "bundle_id": "capp_011CZkZjLP1cWxj5EtMmdgbq",
  "repositories": ["acme-labs/*", "acme/api"],
  "read_only_repositories": ["acme/docs"]
}
```